After an admin at an animation-tools startup finally fixed a Claude setting, the "known exception" that had been recorded for it was gone. The developer's exceptions list, which drops rows only on expiry or manual removal, still showed it.

The exception was an accepted risk (`accepted_risk`), one kind of attestation on the Security posture page in claude.ai. Attestations are people's recorded statements about controls, and they can end with nobody clearing them. On an automatic control (rated by a check) or an information-only control (reported, not rated), a change in the current value, `current_value`, ends the attestation. On some automatic controls, an accepted risk also ends once the check passes.

The list needs these two rules alongside clearing, changing and `review_date`. It can't count on the Compliance API's Activity Feed to announce them, since automatic endings are recorded only sometimes.